**Q: A coworker told me Claude is "just prediction," so there can't be much going on inside. Is he right that it's that simple?**

He has half of it. AI models like Claude do work by prediction, so that part of his claim is accurate. The mistake is concluding that the process must therefore be simple. The mechanism behind the prediction is much more complex than most people would think. One sign of that complexity is the gap between writing and thinking: an AI writes one word at a time, yet it doesn't think one word at a time. If your coworker has 5 minutes, the Claude Academy video "What happens when you talk to AI?" walks through what happens under the hood.